**Q: Our eval harness for a Claude-based agent re-runs any case that fails, and we keep the best result. A colleague says that's inflating our numbers. What should we be doing?**

Your colleague has a point. Once a runner re-runs whole failed cases, you need an explicit rule for which attempt's grade lands in the results. The default rule is strict: a case that passed only on retry counts as a fail. Under that rule, a case that fails on the first run and passes on the second is recorded as a failure.

Whichever rule you choose, count the usage of every attempt, including those whose grades were discarded. Re-running a whole case is a separate matter from retrying a single request after a transient 429 or 529, which should be handled with jittered backoff and capped attempts.